**Code tab SSH sessions and desktop MCP servers (Claude Desktop v2.7032.0)**

SSH sessions in the Code tab of Claude Desktop changed in v2.7032.0 (2026-09-22). On the new connection engine, which is the computer's own OpenSSH and the default on macOS and Linux, the MCP (Model Context Protocol) servers from the user's desktop settings began running under Claude Code on the remote machine. Their tools therefore keep working while the app is closed. The session's MCP list reports two cases: a server that isn't installed on the remote host, and a host that already has its own.